`command-channel-status` is a Zoom Video SDK Web event that fires when the connection status of the command channel, the path for custom messages between participants, changes. Its argument is a boolean: `true` means connected and safe to send commands, and `false` means disconnected. The Zoom plugin in Anthropic's knowledge-work-plugins repository shows the listener:

```javascript
client.on('command-channel-status', (status) => {
    // status: boolean - true when connected, false when disconnected
    if (status) {
        // Safe to send commands now
    }
});
```